**Q: Those session volumes have no running container attached, so they count as unused, right? I'm tidying the Docker Compose host for self-hosted Claude Managed Agents.**

A: A volume with no running container can still belong to a live session. A sandbox, where the agent runs, stops when its session is idle, and the session's files stay in the volume for the next sandbox to find. For that reason, never run `docker volume prune --all` on this Docker host. It deletes the files of live sessions that are between turns.

To see what is using the space, run this command, which shows the size of each volume:

```bash
docker system df -v
```